**Prompt review: asking Claude Cowork for a postmortem**

*Submitted prompt:*

```
Summarize #inc-2026-04-22-checkout-5xx and say what caused it.
```

*Comment 1: replace "summarize."* Ask Claude to reconstruct the sequence of events with timestamps. That request gets a timeline built from evidence rather than memory.

*Comment 2: one cause is too narrow.* Request the root cause and the contributing factors separately. The split forces a real causal chain instead of a single scapegoat line.

*Comment 3: no tone is given.* State that the document is blameless, meaning it describes what the system did rather than who erred. The language then stays on system behavior, and the document survives review.

*Comment 4: the template is missing.* With our template as context, the output drops into our sections, severity scale, and action-item format. Creating a project from the incidents folder keeps the template, severity definitions, and blameless-language guide attached.

*Suggested replacement:*

```
From #inc-2026-04-22-checkout-5xx, reconstruct the sequence of events with timestamps, write the customer impact summary, identify the root cause and contributing factors, and draft the postmortem in our template with owners on every action item. Be blameless: describe what the system did, not who made a mistake.
```

*Two further improvements.* Place a postmortem you like in the working folder, the one folder Claude is pointed at for this incident, and Claude matches its structure and voice. Also append "flag anything you're not confident about" to the prompt, so the reviewer knows which parts of the draft to check first.